A voice assistant reads aloud the first item of each reply. That broke the day its developer began attaching a calendar server in the middle of conversations, because the first item was no longer the answer.

When an MCP connector server is added mid-conversation on the Claude Messages API (beta, with `inline-tools-2026-09-15` and one of `mcp-client-2026-09-15` or `mcp-client-2026-11-21`), the response opens with `mcp_tool_listing` blocks. There is one for every server whose tool list the API fetched, and each has `mcp_server_name` and `tools`. Reading `content[0]` therefore returns a listing. The fix is to branch on each block's `type`. In the Python SDK, where `response` comes from `client.beta.messages.create`:

```python
for block in response.content:
    match block.type:
        case "mcp_tool_listing":
            print(block.mcp_server_name, [tool.name for tool in block.tools])
        case "text":
            print(block.text)
```